When a flagged message puts a Claude Code session on a different model, the user gets a lasting sign of it at the bottom of the interface. Version 2.1.332 introduced this on November 25, 2026, as a footer line that persists during that state. The way to make the line go away is to choose a model through `/model`.